Refining slide content through a chat-based conversation is one of the features claimed by a presentation plugin in the Claude marketplace. The same plugin's listing also says that layouts and themes can be chosen, and that a structure and outline for the presentation can be generated. The plugin that lists these capabilities among its available features is SlidesGPT.